`ToolsFunc` is the Go SDK's name for the tools factory on `EnvironmentWorker`, the SDK worker for self-hosted sandboxes in Claude Managed Agents (beta). Python and TypeScript call it `tools`, and these three SDKs are the only ones that include `EnvironmentWorker`. You register a custom tool, a tool your own code runs, by passing it through this factory together with the built-in toolset. The Python form, where `get_order_status` is the custom tool, is this argument:

```python
tools=lambda env: [*beta_agent_toolset_20260401(env), get_order_status]
```